The early testers of a moving company's damage-claim plugin can still uninstall it, although the rollout script made it compulsory for the whole company. The script assumed that the stricter company rule would stack on top of the testers' rule. In Claude Enterprise, a group's installation setting replaces the organization-wide value for that group's members and does not add to it. With `required` (installed, not removable) set organization-wide and `available` (installable on request) still held by the Pilot group, Pilot members get `available`.

Moving an organization-owned plugin from a pilot to everyone takes two Plugins API calls in this order, both accepting the `write:plugins` scope:

```
POST   /v1/organizations/plugins/{plugin_id}/installation_settings/{target}   # organization-wide value
DELETE /v1/organizations/plugins/{plugin_id}/installation_settings/{target}   # the Pilot group's setting
```

After the removal, testers who belong to no other group holding a setting get `required` too.